**When one phase of a diagram is too sparse**

Sometimes a process flowchart looks right overall, but one phase shows fewer steps than it really has. Extra depth is needed only there. Continuing the conversation with Claude solves this: the user names the phase, lists the missing steps (a sandbox setup or a data mapping session, for instance) and says that the remaining sections should keep their present detail. Claude then expands that one section.